**Q: We'd like a front-desk screen that shows who is visiting each office, using Zoom. What permission lets us read that?**

Look at the Visitor Management group of Zoom's classic OAuth scopes. The read scope there is `visitor_management:read`, which the Zoom plugin for Claude in anthropics/knowledge-work-plugins describes as "View visitor management information". Two APIs come with it: Get a list of visitors by location, and Invitation details by invitationID.

The first gives your screen the visitors for a location, and the second looks up an invitation by its ID. Changes are outside this scope. Check in a visitor, Update an invitation and Delete an Invitation belong to `visitor_management:write`.